**Would switching from the Python SDK's sandbox worker to the Go one get it working on Google Cloud?**

No. For Claude Managed Agents self-hosted sandboxes (beta), none of the pre-built workers support Claude Models on Google Cloud (Anthropic managed). That applies to the workers in the Python, TypeScript, and Go SDKs and to the one in the `ant` CLI. Self-hosted sandboxes are still available on this offering, but you implement the worker yourself, calling the Environments Work endpoints directly. Give that worker the IAM roles and permissions required for environments. Also plan around one related limit: memory stores aren't supported in self-hosted sandboxes on this offering, so sessions that use them must run in a cloud environment.